**Reading an organization's RBAC roles from Rust**

A Rust program that needs to see which role-based access control (RBAC) roles exist in an organization can fetch them as a `Page<RbacRole>` from `GET /v1/organizations/rbac_roles`, or fetch one `RbacRole` from `GET /v1/organizations/rbac_roles/{rbac_role_id}`. Anthropic's Rust SDK wraps those requests as `list(RbacRoleListParams)` and `retrieve(RbacRoleRetrieveParams)` on `client.organization().rbac_roles()`. Roles cannot be added, edited or removed through that resource, since these two reads are all it provides.

```rust
// params: RbacRoleListParams
client.organization().rbac_roles().list(params).await
```